**I'm nervous about letting an assistant delete things on my Padlet boards. If something gets removed by mistake, can I get it back?**

It depends on what was removed. In the Padlet connector for Claude, deleting a post or a section is a soft-delete, and a dedicated restore tool can bring it back. A small number of operations are irreversible: deleting comments, automations, or custom fields, and removing collaborators, invitations, or approved domains. Those operations are annotated as destructive so that the assistant confirms with you before proceeding. A deleted post is therefore recoverable, while a deleted comment is not.